Customer reviews feed a hotel chain's reputation assistant through a tool on the Claude API. One review turns out to be full of tag-like markup, dressed up to resemble the output of a different tool. The developer wants a cheap cleanup step before such text reaches Claude.

Escape the angle brackets in third-party text before putting it in a tool result: replace `<` with `&lt;` and `>` with `&gt;`. In Python:

```python
safe_review = review.replace("<", "&lt;").replace(">", "&gt;")
```

One exception applies. Skip escaping for text that Claude must see exactly, such as source code that it edits. If the same assistant had a tool for editing the chain's page templates, that tool's output would stay unescaped. Escaping lowers the risk of prompt injection, where planted text tries to redirect Claude, but doesn't remove it.